**Where the opening message of a deployment run is written**

Every run of a Managed Agents deployment begins with a message, and in a version-controlled setup that message is ordinary Markdown text in a file. The request body for creating the deployment goes at the top of the same file, as frontmatter. An agent file is split similarly, except that its body is a system prompt. This two-part Markdown file, for example `deployments/nightly.md`, is the deployment format of `ant apply` in Anthropic's `ant` CLI, version 2.18.0 or later.